**Is everything Claude does through the Microsoft 365 connector marked as coming from an agent?**

Not everything. Some email carries a message header that identifies it as agent-initiated, and which items get the header depends on the kind of Microsoft account you connected.

With a work or school account, an email that Claude sends includes the header. Teams messages, file writes, and calendar writes aren't tagged.

With a personal account, emails that Claude sends, forwards, or drafts include the header. Drafts that Claude didn't create aren't tagged, and neither are calendar invitations.

An admin on a work account who checks for the header will therefore find it on Claude's sent email but not on its Teams messages.